**Ruby MCP SDK: version requirements for the weather server tutorial**

The Ruby MCP SDK is the library for building Model Context Protocol (MCP) servers in Ruby. The Ruby track of the "Build an MCP server" weather tutorial, in the 2026-07-28 version of the MCP docs, needs release 1.6.0 or higher of this SDK. It also needs Ruby 3.4 or higher. To see which Ruby is installed on a machine, run:

```bash
ruby --version
```